**`allowWrite`, `Edit`, and `allowRead` entries for a symlinked home in Claude Code**

`allowWrite` entries and `Edit` rules that use `~/` each need a real-path companion when the home directory is behind a symlink, so that Claude Code's sandboxed commands can write there. Add these only after the deny entries have their real paths. With a home directory that resolves to `/data/you`, an `allowWrite` value holds both forms:

```json
["~/work", "/data/you/work"]
```

For a permission rule, place `Edit(//data/you/work/**)` beside `Edit(~/work/**)`. Any `allowRead` entries inside those paths receive the same treatment.